# Worked Example: Tracing Two Responses of a PTC Expense Agent

This trace follows an agent that checks which engineers exceeded their Q3 travel budget. It comes from the Claude Cookbook tutorial on programmatic tool calling (PTC), dated November 24, 2025, which ran `claude-sonnet-4-6` on the Claude API through the Anthropic Python SDK. Under PTC, Claude writes code that calls tools from the code execution environment.

**First response.** `claude-sonnet-4-6` produced a short text, a Python script and one call to `get_team_members` with the input `{"department": "engineering"}`. The script went on to build a list named `expense_tasks`, holding one `get_expenses` call per team member, and to launch them in parallel:

```python
expenses_results = await asyncio.gather(*expense_tasks)
```

**Second response.** The roster had eight people, ENG001 to ENG008, and the parallel step reached the client as eight `tool_use` blocks in one response. A client for PTC therefore has to iterate over the response content and cannot assume a single call.

The calls were not merged into one batch object. Each block had a tool name, a unique `toolu_` ID, a caller and a JSON input. The first of the eight was displayed as follows:

```text
Tool Use: get_expenses
ID: toolu_01Nq2au3W69RmDFZaSdqe6u1
Caller: code execution environment
Input: {"employee_id": "ENG007", "quarter": "Q3"}
```

The next block had a different ID, `toolu_01YYw9cuTSXk7bu7P38qBz6P`, and asked for ENG005.

**Container.** Both responses were logged with the same code execution container, `container_011CVSAwq5J4vNPi3A4P2Rwh`. Only its expiry timestamp differed, moving from 05:41:17 UTC after the first response to 05:41:19 UTC after the second.